**Who runs a custom tool in Managed Agents, and how does the output get back?**

*I expected the platform to execute my custom tool, but I only received an event with its name.*

Your system runs it. In Claude Managed Agents (beta), the `agent.custom_tool_use` event gives you the tool's name, its input and `evaluated_permission`. If the call is allowed, execute it and send `user.custom_tool_result` with the event's ID. In this Python example, `call_tool` is your own function:

```python
client.beta.sessions.events.send(
    session.id,
    events=[{
        "type": "user.custom_tool_result",
        "custom_tool_use_id": event.id,
        "content": [{"type": "text", "text": call_tool(event.name, event.input)}],
    }],
)
```

The ID parameter is `customToolUseId` in Java, `customToolUseID` in PHP, and `CustomToolUseID` in C# and Go.